"Thoroughness at `xhigh` and `max` effort" is the heading in the Prompting Claude Sonnet 5.5 guide under which Anthropic provides a prompt to add to your system prompt. It addresses one behavior: at the `xhigh` and `max` effort levels, Claude Sonnet 5.5 can start its own rounds of review once a task is finished, and those rounds take more time and tokens. Adding the prompt keeps that work on the task. Effort is the parameter that governs the model's thinking, tool calling, and self-verification.